Months ago, an amateur runner told Claude about her asthma while building a training plan. Today she changed her settings so that Claude may keep health details, and she has two questions: does the old remark now count, and how will she know when something is saved?

The setting she turned on is "include sensitive topics in memory," part of the Claude memory update that Anthropic announced on August 25, 2026. Claude saves sensitive topics, such as health, only going forward. Anything from before the setting was turned on isn't saved retroactively, so the months-old remark about asthma stays out of memory, and she would need to mention it again. As for the second question, with the setting on she sees a notice each time Claude saves something on one of these topics to memory.